"I'll put the secret in both places, just in case," decides a developer who is hand-building HTTP calls for a greenhouse controller's backend, which asks Claude to explain odd sensor readings. Two different header styles turned up in examples, and it wasn't clear which was right.

Both styles are valid on the Claude API, but a request should carry only one of them. A Developer API key, the secret made in the Claude Console, goes in the `Authorization` header after the word `Bearer`. The alternative is the `x-api-key` header, which is the legacy form. With `Authorization`, the start of a Messages request looks like this:

```http
POST /v1/messages
Authorization: Bearer YOUR_API_KEY
anthropic-version: 2026-10-21
content-type: application/json
```

The developer keeps the `Authorization` line, swaps in the real key at run time, and removes the duplicate `x-api-key` header.